Nightly patch notes for a network-equipment vendor are written by Claude inside a scheduled job that gets a 25-minute slot. The developer currently kills the connection with a local timer when the slot runs out.

The Claude API has its own clock, the server timeout, which is how long it works on one request. The default is 60 minutes. To shorten it, send the beta header `resumption-2026-10-08` and add this top-level field to the request body:

```json
"server_timeout_minutes": 20
```

The field accepts only an integer from 15 to 60, so it can't extend a request beyond an hour or cut one below 15 minutes. With Resumable Messages (beta) enabled, a request that reaches the limit ends in a 200 response with `stop_reason: "server_timeout"`, and the next job can resume it if the response includes a resumption token.